Simpler geospatial development is the stated aim of one server in the Claude marketplace. Its listing claims "seamless access to TomTom's location services, including search, routing, traffic, and dynamic map rendering with native modules bundled." The product making this claim is the TomTom Maps MCP Server, offered on the marketplace page titled TomTom Maps.